The ending notice is what the Claude Managed Agents (beta) server sends to the session's agent once a dynamic workflow run has emitted `workflow_run.status_ended`, and the agent takes a turn on it. The notice is not an event on any stream, though the events of the agent's turn are. A client shouldn't wait for an `agent.thread_message_received` from the run. A run ended by the session being archived or terminated gets no notice and no turn.